Ravi, a DevOps contractor for a bakery chain, has created the identity provider and now needs an IAM role that Claude can sign in to from the chain's Slack. Claude Tag's AWS role connection uses this trust policy:

```json
{
  "Version": "2012-10-17",
  "Statement": [
    {
      "Effect": "Allow",
      "Principal": {
        "Federated": "arn:aws:iam::123456789012:oidc-provider/identity.anthropic.com/agents"
      },
      "Action": "sts:AssumeRoleWithWebIdentity",
      "Condition": {
        "StringEquals": {
          "identity.anthropic.com/agents:aud": "sts.amazonaws.com"
        },
        "StringLike": {
          "identity.anthropic.com/agents:sub": "wimse://identity.anthropic.com/org/org_01Hx7rQkPzT9sN3mVbJw2eYd/agent/*"
        }
      }
    }
  ]
}
```

He changes two things. The account ID becomes the chain's own, while the rest of the provider ARN is the same for every account. The `sub` value becomes the chain's **Subject prefix**, copied from the **Connect an AWS role** dialog in **Cloud roles**, followed by `*`. Both conditions must stay in the policy. Each condition key starts with `identity.anthropic.com/agents:`, which is the issuer without `https://`.